When Claude controls a desktop for your application, the screenshots and any files involved are captured and kept in the environment that you run, and Anthropic is not the party storing them. Your application decides where and how this data is held, because the tool runs on the client side. That design is why the computer use tool is eligible for zero data retention, subject to restrictions on Covered Models.